# Decision guide: `no_verdict` reasons on a Claude Desktop gateway deployment

A verdict is the model provider's decision on an action Claude takes in Auto mode. In Claude Desktop's diagnostic report, a `cli_api_auto_mode_server_check` line with `no_verdict` carries a reason that points to the next step. Two remedies below turn off **Server-side Auto mode checks** so that Claude Code's built-in safety check reviews actions. That option lasts only until the built-in check ends on February 16, 2027, at 18:00 UTC.

**Is the reason `other_tool_use_ids`?** The verdicts' IDs match none of the response's actions. Make the gateway return the provider's `tool_use` IDs unchanged.

**Is it `server_unrecognized_result`?** The session can't read the `safeguard_results` response field, and actions needing review don't run. While the built-in check exists, turn the setting off for now. Then compare what the gateway returned to the client with the pass-through requirements: the `dangerous-tool-use` beta value, `safeguards`, `safeguard_results`, and `tool_use` IDs, all unchanged.

**Is it `server_no_result`?** Either part of the review was dropped in transit or the provider returned nothing. Check both what the gateway sent upstream and what it returned against those requirements. If everything passed through, apply the next answer.

**Is it `server_unsupported` or `server_unavailable_disabled`?** The first means the provider doesn't run the review for this model or key, and the second means it has switched the review off. Use a provider and model that run the review, or temporarily turn the setting off while the built-in check remains.

**Is it another `server_unavailable_` reason?** The provider couldn't run the review on this attempt. Retest later, and send the report to your Anthropic representative if the line recurs.